**Q: What filters does the trial search in the clinical-trial-protocol-skill accept, and how many results can come back?**

Anthropic's clinical-trial-protocol-skill relies on the `search_clinical_trials` tool of its required clinical trials MCP server. The tool searches by:

- `condition`: a disease or condition, such as "pancreatic cancer".
- `intervention`: a drug, device or treatment, such as "pembrolizumab" or "CAR-T".
- `sponsor`: a sponsor or collaborator name, such as "Pfizer" or "NIH".
- `location`: a city, state or country, such as "California" or "Boston".
- `status`: "recruiting" (the default), "active", "completed" or "all".
- `phase`: "1", "2", "3", "4" or "early_phase1".

The `max_results` parameter defaults to 25 and has a maximum of 100.